**Q: Is Claude Code terminal-only?**

No. The terminal is one of several interfaces, meaning the places where you send Claude prompts and see its work. You can access Claude Code through:

- the terminal
- the desktop app
- IDE extensions
- claude.ai/code
- Remote Control, which controls your own machine from a browser
- CI/CD pipelines

The interface is a separate idea from the execution environment, which is the machine where Claude edits files and runs commands. The desktop app, for instance, can be used to work on code that sits on a remote machine in an SSH session.